An organization on Claude Platform may find that it cannot turn on HIPAA readiness because of an answer given earlier in the Verification Portal (https://portal.anthropic.com). Creating or linking an organization there usually includes confirming that it handles no protected health information (PHI). Anthropic stores that confirmation, which bars PHI from the organization as a whole and not just from one workspace. Workloads with PHI then have to run in an organization without Enterprise Frontier Safeguards (EFS, beta), the feature that this no-PHI record relates to.